At a board-game marketplace, the coding agent's tool calls are screened by an additional step before they execute, and the developer wonders whether the advertised saving from cheaper helpers survives that overhead. Anthropic's subagent measurement on Claude Managed Agents (October 21 to 23, 2026) offers a reference point.

There, every agent used two custom tools in place of the platform's built-in ones: a shell and a file editor, both run in each attempt's own sandbox. Their calls went through an extra check that belonged to the evaluation's safety setup, and the reported costs leave that check out.

With it omitted, Claude Opus 5.5 at `medium` with Claude Haiku 5.5 subagents and a delegation prompt cost 32% less than Claude Opus 5.5 alone at `medium`. With the check counted, the saving was 27% (95% interval 25% to 30%), the closer comparison for this developer.